**What stops the reasoning at the top setting**

A mathematics graduate student builds a tool that hunts for gaps in draft proofs overnight. He wants the deepest reasoning Claude offers, and he looks for a separate field to cap how long it can reason.

The fit is adaptive thinking on the Claude API with effort set to `max`. Adaptive thinking (`thinking={"type": "adaptive"}`) lets Claude determine whether and how long to think, and effort controls how readily it does so. At `max`, Claude thinks the most readily and the most deeply, and the only bound on the length of that thinking is the request's `max_tokens`. Adaptive thinking accepts no `budget_tokens`.

So `max_tokens` is the number he should choose with care. At `high` effort and above, Claude is more likely to use all of it, so the limit needs room. Even `max` does not guarantee a thinking block.